**Enterprise admin here. If we block a connector's tool for the organization, can members still open its MCP App from the Artifacts page in Claude?**

They won't find it listed there. On Team and Enterprise plans, Claude doesn't list an MCP App on the **Artifacts** page when the organization has set either the marked tool or its connector to **Blocked**. The marked tool is the one that the developer declared as a global entry point, which is what lets Claude list the app.

Members see no error explaining the absence. The organization's setting is a separate condition from a user's own choices, so a member who has connected the connector and left it turned on still won't see the app.